A config change plus an eval sweep is what moving a commerce agent to a better model should take, with everything else continuing to work. The reason given is that little of the design depends on the model: policy is enforced in the harness, product requirements are captured as evals, existing procedures live in skills, and existing systems are reached through tools. That is the claim of the authors of "A guide to the anatomy of effective commerce agents," which Anthropic published on September 2, 2026.